`web_fetch_20260209` is the version of Claude's web fetch tool that offers dynamic filtering only, meaning that Claude can write and run code to filter fetched content before it reaches the context window. Because of dynamic filtering, this version and later ones (`web_fetch_20260309` and `web_fetch_20260318`) are not eligible for Legacy ZDR or EFS ZDR by default. ZDR stands for zero data retention. The definition below is one that the default exclusion covers:

```json
{"type": "web_fetch_20260209", "name": "web_fetch"}
```